Gustavo is the one person at a consulting firm who knows how client slide decks should look. He is tired of fixing decks that colleagues draft with an AI agent, since the agent has no idea of his formatting rules.

Agent Skills let him hand over that domain expertise. The format captures specialized knowledge as reusable instructions and resources, and presentation formatting is one such kind of knowledge, alongside legal review processes and data analysis pipelines.

Gustavo creates a skill folder and writes his rules as instructions in its `SKILL.md` file, with a `name` and a `description` saying the skill formats presentations. He places the firm's deck template in the optional `assets/` directory, which holds templates and resources. A colleague in the legal team could capture her contract review process as a separate skill in the same manner.